# Annotated terminal session: undoing an upgrade on Docker Compose

An operator of self-hosted Claude Managed Agents added an encryption key during an upgrade, went back to the old release, and found `no encryption key is configured` in the Compose log. The old release needs that key. A server that has a key can't use unencrypted secrets, so any remaining ones must be encrypted too.

The operator begins in an editor, copying the `CMA_STORE__CREDENTIALS_ENCRYPTION_KEY` line from the new `.env` into the old `.env`. Then, from the old Compose directory:

```bash
docker compose down
```

The next two commands run in the *new* Compose directory. The first starts the server. The second picks the binary for the machine's architecture and runs `reseal`, which encrypts the leftover secrets:

```bash
docker compose up --build -d cma-server
docker compose exec cma-server sh -ec '
  case "$(uname -m)" in x86_64) plat=linux_amd64 ;; aarch64) plat=linux_arm64 ;; esac
  exec "/opt/cma-server/bin/$plat/cma-server" reseal -config /etc/cma-server/config.yaml'
```

Redeploying the old release comes only after this step.

If that release is 0.16.x or earlier, the operator has one more thing to tell users. These releases can't always continue a session that the newer release served, so anyone whose session fails should open a new one. The error shows what happens to the earlier session:

- With `model_request_failed_error` on every turn, it can continue after the next upgrade. The text reads `The block is bound to a different conversation` on the Claude API and `the model request failed with status 400` on other providers.
- With `unknown_error`, it has ended and can't continue.